**Keeping claude.ai project labels in sync with your own tooling**

Say a new team is formed and its claude.ai projects need a label so their usage and cost are classified correctly. A Claude Enterprise organization can script this: look up the existing tag keys, append the team's value to the right key's list, then apply it to the projects. All three steps have been possible since December 10, 2026 through the Admin API for project tags, which launched in beta.